**Support that tapers across a task set**

On a tiered worksheet, help can shrink as students move through the problems: the first task is preceded by a scaffold block, the second task's scaffold is lighter, and the remaining tasks appear with none. The taper is built from the block placed ahead of each task, while the task wording itself comes unchanged from the `shared` registry in `differentiation.json`. Anthropic's `k12-lesson-differentiation` skill refers to this progression as the R7 fade pattern.